# What `/pdf-viewer:open` accepts and what it offers next

Anthropic's knowledge-work-plugins repository on GitHub includes the PDF Viewer plugin, whose `/pdf-viewer:open` command shows a PDF in a live viewer. Two lists in the command's instructions are compared here: the places a document can come from, and the offers Claude is told to make once the document is on screen.

## Supported sources

| Source | What to provide |
|---|---|
| Local file | A path, or a file dragged and dropped into the working directory |
| arXiv | An arXiv link; the form `arxiv.org/abs/...` auto-converts to the PDF URL |
| Direct HTTPS PDF URL | The PDF link, not a landing page |

The two web sources differ in how much care the address needs. With arXiv, the abstract link is enough, because it is turned into the PDF URL automatically. For other HTTPS addresses, the user is expected to give the link that points at the PDF itself.

## Offers after display

What Claude is told to suggest depends on the type of document rather than on where it came from.

| Document type | Next step Claude offers |
|---|---|
| Contract or report | Highlighting key sections or adding review notes |
| Form | Help filling in its fillable fields |
| Academic paper | Walking through and annotating the key findings |

A form dropped into the working directory therefore counts as a local file and leads to an offer of help with its fields, while a contract opened from a direct HTTPS link leads to an offer of highlights or review notes.